**Should I bail out on a session error event?**

*Habit tells me to stop as soon as I see an error. Does that hold for Claude Managed Agents streams in Go?*

No. When `anthropic.BetaManagedAgentsSessionErrorEvent` arrives on a session's event stream (Go SDK, beta namespace), work can still be open, so the loop should continue reading. Report the text from `event.Error.Message` and leave the exit to the status events: termination, or idle with a stop reason other than `requires_action`.

```go
events:
for stream.Next() {
    switch event := stream.Current().AsAny().(type) {
    case anthropic.BetaManagedAgentsSessionErrorEvent:
        fmt.Printf("\n[Error: %s]\n", event.Error.Message) // keep streaming
    case anthropic.BetaManagedAgentsSessionStatusIdleEvent:
        if event.StopReason.Type != "requires_action" {
            break events
        }
    case anthropic.BetaManagedAgentsSessionStatusTerminatedEvent:
        break events
    }
}
```

Errors of the stream itself are checked separately, with `stream.Err()` once the loop is over.